The process-letter skill in the Investment Banking plugin of Anthropic's anthropics/financial-services repository lists what a buyer should include in an initial indication of interest (IOI). The items are a proposed valuation range expressed as enterprise value; the form of consideration (cash, stock, earnout, rollover); financing sources and certainty; key due diligence requirements; an indicative timeline to close; any conditions or contingencies; and a brief description of the buyer and its strategic rationale.